**Review of a recovery script for a failed MCP tunnel Helm install**

A teammate proposed a recovery plan for a Claude Enterprise MCP tunnel whose Helm install ended in a hook error: delete the `mcp-tunnel` namespace, then install again from scratch. The review comments follow. They apply to research preview tunnels in claude.ai only on release 3.0.0 or later.

**Remove the deletion.** Neither the `mcp-tunnel` Secret nor its namespace should be deleted after a hook error. The Secret can contain a certificate authority (CA) that is already on the tunnel.

**Read the error first.** The setup Job records what went wrong. Correct that error, then run setup again.

```bash
kubectl -n mcp-tunnel logs job/mcp-tunnel-setup
```

**Handle the case where the Job's pod never started.** Describe the pod and correct what the output names:

```bash
kubectl -n mcp-tunnel describe pod <pod>
```

The same command is the fallback during a stalled rollout, whenever a new pod has a status with no specific fix. Correct what it reports and apply the change.

**Note the other place where setup is rerun.** A new pod stuck at `Init:0/1` may lack the server certificate's Secret or one of its keys. The remedy is to run setup again or to create `tunnel-tls` again.

**Don't hard-code the name.** Helm troubleshooting commands are written for `values.yaml` and the name `mcp-tunnel`. Our second install has a different name, which must replace `mcp-tunnel` in each step and command.

**State who else can use it.** Installs managed with Argo CD or `kubectl apply`, Kustomize included, follow the Helm instructions wherever their own tool has none.